# `CLAUDE_CODE_OAUTH_TOKEN` after a 401

`CLAUDE_CODE_OAUTH_TOKEN` is the environment variable that gives Claude Code a long-lived token to authenticate with. After a request fails with a 401, Claude Code keeps sending the value that was set and doesn't switch to a stored login's token. In `/status`, this credential appears as an `Auth token` row reading `CLAUDE_CODE_OAUTH_TOKEN`. There are two ways to recover: generate a fresh token with `claude setup-token` and restart with it, or unset the variable and run `/login`. Versions before v2.1.225 could replace the value mid-session.